Camera, microphone and share wait until joining the session has been confirmed. A Zoom Video SDK app on macOS therefore joins first, receives join confirmation, and starts its media afterward. That timing is the fourth of six operational steps listed on the macOS Lifecycle Workflow page, which is part of the video-sdk skill of the Zoom plugin in Anthropic's knowledge-work-plugins GitHub repository.